Relaying every build by hand is "fine for 2 rounds, not for 50," in the judgment of the Claude Code Migration Kit, which says Run 3 handled the survey build step that way. A human who wants no setup can still run each round's build personally, piping it as `[build command] 2>&1 | tee migration/build-output-rN.txt`, with `[build command]` replaced by the project's build command. The files and the contract match those of the build daemon. Anthropic's prompt `prompts/05-survey-build.md` offers this as its zero-setup fallback.